**Consensus: a literature connector for Claude**

Consensus is a connector that links Claude to peer-reviewed scientific literature. A connector, in this sense, gives Claude access to an outside service during a conversation. The Claude marketplace lists Consensus under the tagline "Explore scientific research."

According to its marketplace listing, the process begins with a research question asked in plain language. Consensus then searches more than 400 million academic papers, which come from three sources: Semantic Scholar, OpenAlex, and PubMed. It returns the studies that are most relevant to the question, so that an answer can cite the research behind it.

The listing names four kinds of question for which Consensus can find studies:

- scientific questions
- medical questions
- health questions
- social-science questions

It also names the people Consensus is built for. These are students, researchers, clinicians, and educators, along with anyone who wants answers grounded in published research. The last group makes the intended audience wider than the four named roles, since it is defined by what a person wants from an answer and not by profession.

The subjects and the audience can be paired in many ways. A clinician might bring a medical question, an educator might bring a social-science question, and a student might bring a scientific one. In each case the steps that the listing describes stay the same: the person asks in ordinary language, Consensus searches the papers from Semantic Scholar, OpenAlex, and PubMed, and the most relevant studies come back for the answer to cite.